**Showing the passage behind a statement**

Staff at a hotel group ask an internal Claude assistant about housekeeping procedures. Their manager, Wanjiru, wants each statement shown beside the handbook wording that supports it. The developer was about to write code that guesses the matching passage.

The Claude API already returns it. When handbook pages are sent as `search_result` blocks with citations enabled, each citation in Claude's answer has the type `search_result_location` and looks like this in Python:

```python
{
    "type": "search_result_location",
    "source": "handbook.example.com/linen",
    "title": "Changing linen",
    "cited_text": "Change linen every third day of a stay.",
    # ...plus a few fields that locate the quote in your search results
}
```

`cited_text` is the quote, `source` and `title` identify the document, and a few more fields locate the quote within the search results the app sent. The developer can display `cited_text` directly next to Claude's words.